**Interactive mode of `sra_geo_fetch.py download`**

The `-i` flag turns on interactive mode for `sra_geo_fetch.py download`, the FASTQ download command in the nextflow-development skill of Anthropic's bio-research plugin. The skill's GEO/SRA acquisition guide recommends it when a study has multiple data types. The command prints a numbered menu of sample groups, each with its sample count, range of GSM identifiers and size, plus option [0] to download all samples.

```bash
python scripts/sra_geo_fetch.py download GSE110004 -o ./fastq -i
```

For GSE110004, the menu lists [1] RNA-Seq (paired) with 42 samples at ~87.4 GB and [2] RNA-Seq (single) with 7 samples at ~4.5 GB.